**`.test.ts` files for Claude Code mods**

A `.test.ts` file holds the automated tests for a Claude Code mod. Its name must end in `.test.ts`, as in `first-mod.test.ts`, and it can live anywhere inside the plugin directory. The file imports the test kit, a test library, from the `claude-code/testing` module:

```typescript
import { expect, test } from 'claude-code/testing'
```

Each such file has to declare at least one `test()`. A file with none makes the `claude plugin test` run fail with the message `declares no test(): nothing ran`.